**All I have is a session ID from Claude Managed Agents, `sesn_abc123`. End to end, what Ruby gets me from that string to a saved file?**

Three lines: list, download, write.

```ruby
files = client.beta.files.list(scope_id: "sesn_abc123", betas: ["managed-agents-2026-04-01"])
content = client.beta.files.download(files.data[0].id)
File.binwrite("output.txt", content.read)
```

The session ID goes in `scope_id`, and the list call also passes the beta value `managed-agents-2026-04-01` in `betas:`. The listed files are in `files.data`; this example takes the first one and gives its `id` to `client.beta.files.download`. Calling `read` on the download result yields the contents, and `File.binwrite` saves them to disk as `output.txt`. The `client` is an ordinary `Anthropic::Client.new`.